**`parentSettingsBehavior: "merge"` with cumulative metrics**

`parentSettingsBehavior: "merge"` must accompany `OTEL_EXPORTER_OTLP_METRICS_TEMPORALITY_PREFERENCE` (the variable that selects cumulative metrics) whenever that variable is added to a machine's managed settings in a Claude apps gateway deployment. Set it in the highest-priority source on that machine. If it is missing, Code tab sessions under a `cli` policy lose the egress allowlist. Those sessions and Cowork sessions also lose other policy that Claude Desktop passes to them as parent settings.